**`anthropic.CitationsConfigParam` on search results**

`anthropic.CitationsConfigParam` is the Anthropic Go SDK struct that turns on citations for a Claude API `search_result` block, the block type for text a developer has retrieved. It is assigned to the `Citations` field of `anthropic.SearchResultBlockParam`. Its `Enabled` field is set with the helper `anthropic.Bool(true)`, and the struct itself is written as a value, with no `&` in front.

```go
Citations: anthropic.CitationsConfigParam{Enabled: anthropic.Bool(true)},
```